**Finding who last changed a memory, and when**

The author of a memory's most recent change is found on a memory version: follow the memory's `memory_version_id` to the version it references and read `created_by` there. The time of that change is on the memory itself as `updated_at`, next to its creation time, `created_at`, each an RFC 3339 timestamp. Both timestamps and `memory_version_id` are returned by `anthropic_beta_bedrock_memories`, a data source in the Anthropic Terraform provider.